Wanting each release to be traceable, the developer of a ski resort's lift-status bot wrote a deploy step that stamps the release date onto the end of every versioned string. The step also touches the Claude model name, and calls have failed since then.

The stamped name is a constructed model ID, and guessed or constructed IDs cause errors on the Claude API. Seventeen of the 18 current Claude models have no dated full ID listed and are called by their alias, the short undated identifier. Examples are `claude-opus-5-6`, `claude-sonnet-5-6` and `claude-haiku-5-5`. The lone dated ID, `claude-haiku-4-5-20251001`, belongs to Claude Haiku 4.5 and is no template for other models.

The fix exempts the model from stamping and records the date separately:

```python
MODEL = "claude-sonnet-5-6"   # exact alias, never suffixed
RELEASE_DATE = release_date   # the app's own tracking value
```